**Editing conversation history on Claude Opus 5.6**

Suppose an application rewrites an earlier message in a conversation and then sends that conversation to Claude Opus 5.6 along with the thinking blocks from the model's previous responses. That request can fail with a 400 error. The name to look up for this behavior is "preserved thinking", and Anthropic explains the reason for the error at https://platform.claude.com/docs/en/build-with-claude/preserved-thinking.